Dx Devextreme, the DevExpress plugin in the Claude marketplace, lists fourteen DevExtreme skill topics. In the order of its description they are App Setup, DataGrid, Scheduler, Form, Chat, Button, SelectBox, DateBox, CheckBox, NumberBox, TextBox, TextArea, DataSource and Theming. The plugin offers these skills for Angular, React, Vue, jQuery and ASP.NET Core Controls.